Changing an outbound campaign's status and updating the campaign itself fall under different Zoom classic OAuth scopes, according to the Zoom plugin's scopes reference in anthropics/knowledge-work-plugins. The status update goes with campaign creation under `contact_center_outbound_campaign:write:admin`, while the API Update an outbound campaign has its own scope, `contact_center_outbound_campaign:update:admin`. Two more scopes complete the set of four for Zoom Contact Center campaigns: deletion uses `contact_center_outbound_campaign:delete:admin`, and listing or getting campaigns uses `contact_center_outbound_campaign:read:admin`.